Reading a Claude Managed Agents (beta) stream from the top of a normally completing turn, with `agent.message` previews on, a client first sees one `session.status_running`. After that, every model request yields the same inner run: an `event_start` announcing the message, an `event_delta` for each text fragment, and then the buffered `agent.message` with the finished content. The events that mark where such a run begins and ends are `span.model_request_start` before it and `span.model_request_end` after it.